# How EnvironmentWorker protects the server's copy of a memory store

A memory store lets managed-agent sessions keep files from one session to the next. In the `docker-memory` self-hosted sandbox demo in anthropics/claude-quickstarts, the server holds the lasting copy, and each session's Docker container holds a temporary one. The Python SDK's `EnvironmentWorker`, running in the container, fetches the store into `/mnt/memory/<store-slug>` ahead of the session's tools and deletes that directory at teardown. Between those two points the agent edits ordinary files, and two rules govern how writes and removals reach the server.

The first rule concerns writes from several sessions. Two sessions may share a store, so every upload is sent with a `content_sha256` precondition. Sessions that write different files have their work merged cleanly. When two sessions race on one file, the loser's push is discarded, which keeps the file from being corrupted but means that the losing edit does not land.

The second rule concerns files that vanish locally. A missing file is not treated as an immediate instruction to delete. The removal propagates only after two conditions hold: the file has stayed gone for 30 seconds, and a re-check has taken place. A directory that gets wiped therefore re-downloads its contents instead of emptying the store.

| Event in the container | Result |
|---|---|
| Two sessions write different files | Clean merge |
| A session loses a same-file race | Its push is dropped |
| A file stays deleted for 30s and through a re-check | Delete propagates |
| The directory is wiped | Files re-download |